# Decision guide: which part of "Getting more out of Claude Platform" matches a developer's question

Anthropic's Code with Claude session "Getting more out of Claude Platform" covers several Claude Platform capabilities. A developer can match a question to the relevant topic as follows.

| The developer's question | What the session says it offers |
|---|---|
| How can an agent get smarter at a reasonable cost? | The advisor strategy, presented as a cost-effective way to boost intelligence |
| How can a long-running agent avoid carrying excess context? | Tool search, programmatic tool calling and compaction |
| What does prompt caching look like when it is done well? | A live demonstration of great prompt caching |

Someone building an agent that works over a long stretch would look to the second row. According to the session description, attendees will "learn to keep context lean for long-running agents" with compaction, programmatic tool calling and tool search. A developer whose main concern is intelligence would turn to the advisor strategy, while one who wants an example of caching done well would watch the prompt caching demo.

All of these topics sit under the three aims that Anthropic set for the session, which are cutting cost, managing context and boosting intelligence. The format is live demos, and the stated purpose is to show how the latest platform capabilities can be put to work.